A developer who wants a corrected `README.md` back from an agent will not find the corrections in the uploaded file. Claude Managed Agents (beta) mounts inputs as read-only copies, and the agent has to put its changes at a new sandbox path. For the revision to be downloadable through the Files API as a file scoped to the session, the agent can write it to `/mnt/session/outputs/`. It may take a few seconds after the session goes idle to be listed. Amazon Bedrock differs, since its sessions get files without the Files API.